**Q: What is Claude supposed to pull out of my description when I run /draft-response from Anthropic's customer-support plugin? I'd like to give it the right details up front.**

The skill's first step tells Claude to parse your input for six things:

- **Customer**: who the message is for.
- **Situation type**: question, issue, escalation, announcement, negotiation, bad news, good news or follow-up.
- **Urgency**: whether it is time-sensitive and how long the customer has been waiting.
- **Channel**: email, support ticket, chat or other, with formality adjusted accordingly.
- **Relationship stage**: new customer, established, or frustrated/escalated.
- **Stakeholder level**: end user, manager, executive, technical or business.

For the customer, the skill also says to look up account context if it is available.